A credit analyst faces a stack of annual reports and filings, plus an earnings call taking place that afternoon. He wants to search the written material, read some of it in full, skim the rest, and follow the call as text. The Quartr plugin in the Claude marketplace lists five document and transcript tools:

```
list_documents
read_document
search_documents
get_document_summary
read_live_transcript
```

Four of the names concern documents: listing them, reading one, searching them and getting a summary. The fifth, `read_live_transcript`, is the one whose name matches the afternoon call. Quartr's listing states that it gives access to live and historical earnings calls, transcripts with speaker identification, slide presentations, filings and reports from public companies.